`description`, a field set through `client.beta.agents.create` in the Python SDK, can serve two roles for a Claude Managed Agents (beta) agent whose roster of delegation targets includes `{"type": "self"}`. It can state the agent's overall job, and it can say what a spawned copy of the agent should own. For a research assistant, one sentence covers each role:

```python
name="Research assistant",
description="Researches a question end to end. A copy can be spawned to own one well-scoped sub-question.",
```